**Unpausing a Managed Agents deployment with AWS credentials**

A caller holding an AWS access key ID, secret access key and session token can unpause a Managed Agents deployment by signing a POST with SigV4. The region appears twice, in the hostname and in the signing string, and the workspace goes in `anthropic-workspace-id`:

```bash
curl https://aws-external-anthropic.$AWS_REGION.api.aws/v1/deployments/$DEPLOYMENT_ID/unpause \
    -X POST \
    -H 'anthropic-version: 2026-10-21' \
    -H 'anthropic-beta: managed-agents-2026-04-01' \
    --aws-sigv4 "aws:amz:$AWS_REGION:aws-external-anthropic" \
    --user "$AWS_ACCESS_KEY_ID:$AWS_SECRET_ACCESS_KEY" \
    -H "x-amz-security-token: $AWS_SESSION_TOKEN" \
    -H "anthropic-workspace-id: $ANTHROPIC_AWS_WORKSPACE_ID"
```

This is how the beta Unpause Deployment endpoint is called on Claude Platform on AWS.